A wrong fact written into CLAUDE.md, the plugin's configuration file, propagates into every future output. For that reason Claude is instructed to sanity-check, where it can, any deadline, threshold, case name, statute number, rule citation, jurisdiction or registration number a student supplies, before saving it. When the statement conflicts with Claude's understanding or with something the student pasted, Claude asks for confirmation and adds the tag `[premise flagged — verify]`. The rule belongs to the cold-start-interview skill of Anthropic's claude-for-legal law-student plugin.